A translation agency's app asks `claude-opus-5-6` to translate client webpages. The developer's retry logic watches for failed HTTP statuses, but it never fires, even when a client's site is down and no translation arrives.

With the web fetch tool, a failed fetch is not a failed request. The Claude API returns a 200 (success) response and represents the error in the body:

```json
{
  "type": "web_fetch_tool_result",
  "tool_use_id": "srvtoolu_a93jad",
  "content": {
    "type": "web_fetch_tool_result_error",
    "error_code": "url_not_accessible"
  }
}
```

The model receives this error result and continues the turn, so the response can still contain text. To detect the problem, the app loops over the response's `content` blocks, finds each `web_fetch_tool_result`, and checks whether its inner `content` has the type `web_fetch_tool_result_error`. The `error_code` field then gives the reason.